**Code review: the PowerPoint step of a Claude Skills pipeline**

The Python code below is the second of three steps (Excel, PowerPoint, PDF) in the reporting pipeline of the Claude Cookbook notebook "Claude Skills for financial applications" (October 15, 2025, Anthropic SDK 2.0.0 or later).

```python
pipeline_tokens = {"input": 0, "output": 0}  # set once, before step 1

ppt_response, ppt_results = create_skills_message(
    client,
    ppt_pipeline_prompt,
    [{"type": "anthropic", "skill_id": "pptx", "version": "latest"}],
    prefix="pipeline_2_summary_",
    show_token_usage=False,
)
pipeline_tokens["input"] += ppt_response.usage.input_tokens
pipeline_tokens["output"] += ppt_response.usage.output_tokens
```

**Return values: correct.** The notebook's helper `create_skills_message` hands back a pair. `ppt_response` is the API response, and `ppt_results` is a list of results for the downloaded files, so unpacking into two names is right.

**Token accounting: correct.** One dictionary begins at zero and accumulates `usage.input_tokens` and `usage.output_tokens` after each step. The call passes `show_token_usage=False`, and the pipeline code keeps the running total itself. Token usage optimization is one of four benefits the notebook claims for pipelines, along with consistent data across all documents, reduced total generation time and scalability to multiple report types. This tally shows what a run consumed.

**Data flow: worth a comment.** Nothing from the Excel step is passed to this call. Each document comes from a separate request with one prompt and one Skill. The slide figures, including revenue of $3.2M and 850 customers, are typed into `ppt_pipeline_prompt`:

```python
ppt_pipeline_prompt = """
...
• Revenue: $3.2M (+15% QoQ)
• Customers: 850 (+8.9% QoQ)
...
"""
```

The PDF step is built the same way. The documents agree only as long as those typed figures match the data given to the Excel step, so anyone reusing this code with new data has to update them.